The vendor-check skill in Anthropic's Legal Productivity Plugin includes a gap analysis covering six items: a non-disclosure agreement (NDA), master services agreement (MSA), data processing agreement (DPA), statements of work (SOWs), service level agreement (SLA) and insurance certificate. It flags gaps that may matter for the relationship type, for example an MSA with no DPA when the vendor handles personal data. Its template reads:

```
## Agreement Coverage

[CHECK] NDA -- [status]
[CHECK/MISSING] MSA -- [status or "Not found"]
[CHECK/MISSING] DPA -- [status or "Not found"]
[CHECK/MISSING] SOW(s) -- [status or "Not found"]
[CHECK/MISSING] SLA -- [status or "Not found"]
[CHECK/MISSING] Insurance Certificate -- [status or "Not found"]
```